A partner at a small firm refuses any tool that forces her to export agreements out of Word or reformat them afterward. Spellbook's Word add-in is built for that objection. CEO Scott Stevenson describes it as "kind of like Claude Code, but for contracts": Spellbook's Claude-powered agents spot issues, negotiate terms, and revise agreements directly in the document, so lawyers keep their file format, formatting, and habits. Two tools sit around the add-in. A drafting tool retrieves language the team has used before, which lets the partner reuse her firm's own clauses. A chat feature answers questions with citations a lawyer can check, so she can verify an answer against its basis.